Keeping a business running through a migration depends on its mission-critical functions surviving the cutover. Custom code and integrations are what need fixing for that to happen, and remediating them is a task assigned to AI agents in Tessera AI. The claim comes from the vendor's own Claude Marketplace listing, where Tessera AI appears as a Claude-powered product for enterprise transformation.